The "Fast Decision Tree", step 7 of the Video SDK React Native runbook in the partner-built Zoom plugin (anthropics/knowledge-work-plugins), links symptoms in a Zoom Video SDK React Native app to probable causes. Two of its entries are "Media state stuck -> listener binding/order issue or permission/device problem" and "Inconsistent behavior after update -> wrapper/native SDK version mismatch." The first concerns event listeners, permissions and devices, while the second concerns the versions of the wrapper and the native SDK.